The data science team at a retailer wants its lead, Anika, to set up Claude for the team's own Slack channel. The Owner, Greg, agrees, but he doesn't want her changing settings for the whole company.

Claude Tag, which runs Claude in Slack, has a role for this: the channel manager. A channel manager is a member of the Claude organization who can set up Claude in specific channels without the Owner role. Channel managers are available on the Enterprise plan and are named one channel at a time, so Greg names Anika for the data science channel and repeats the step if she takes on a second channel. She has to be a member of that channel in Slack.

The broader option, also on Enterprise, is the **Claude Tag Admin** permission, which delegates Claude Tag administration across workspaces and channels. That is more than Anika needs.